A solo app developer connects Claude Code directly to the Anthropic API. A friend's sessions already have their actions checked by the server, his don't yet, and he would prefer not to wait for the rollout to reach him.

He can opt in to server-side classifier review, in which auto mode asks the server to check actions instead of Claude Code sending its own classifier requests. On a direct connection to the Anthropic API, an environment variable turns it on in a session that doesn't have it yet:

```bash
CLAUDE_CODE_AUTO_MODE_SERVER=1 claude --permission-mode auto
```

Two conditions apply. `CLAUDE_CODE_AUTO_MODE_SERVER` requires Claude Code v2.1.281 or later on a direct connection. It also doesn't turn review on when `CLAUDE_CODE_DISABLE_EXPERIMENTAL_BETAS=1` is keeping it off, so he should check his environment for that variable first.